# Review memo: proposal to use the company CA for an MCP tunnel

**Proposal.** A platform team deploying a Claude Enterprise MCP tunnel wants the "Your own CA" option, where you create the certificate authority (CA) and give it to the stack's setup component. To save work, the team suggests supplying the company CA.

**Decision.** Rejected. This option places the CA key inside the deployment. On Kubernetes, whoever can read the namespace's Secrets can read that key. On Docker Compose, the same is true for whoever can read `data/`. The company CA stays out.

**Would a setup token avoid the exposure?** No. With a setup token, the setup component runs at the start of the install and saves its own CA and the server certificate in the `mcp-tunnel` Secret, so readers of the namespace's Secrets can still reach a CA key.

**Required change.** Generate a CA that serves this single tunnel, working in a new, empty directory:

```bash
(umask 077; openssl req -x509 -newkey ec -pkeyopt ec_paramgen_curve:secp384r1 \
  -pkeyopt ec_param_enc:named_curve -nodes -sha384 -days 1825 -keyout ca.key -out ca.crt \
  -config <(printf '%s\n' '[req]' prompt=no distinguished_name=dn x509_extensions=ca \
    '[dn]' 'CN=MCP Tunnel CA' '[ca]' basicConstraints=critical,CA:TRUE,pathlen:0 \
    keyUsage=critical,keyCertSign,cRLSign subjectKeyIdentifier=hash))
```

The command needs OpenSSL 3 and runs in bash or zsh. It writes an EC key on the `secp384r1` curve to `ca.key` and a certificate named `MCP Tunnel CA` to `ca.crt`, under `umask 077`.

**Scope of this review.** Following the chart deployment steps yields a reference deployment only. Fitting it to our security requirements is our organization's responsibility, so the team should bring the remaining settings to review as well.